**We moved our async-tools agent to Claude Haiku 5.5. Can we keep packing a ready result and the user's new text into one message, as the general rule says?**

On that model, split them. The situation is this: Claude ended its turn while an async call on the Claude API was running, your application is waiting, the user writes, and a late result (the delayed `tool_result` for that call) is ready. The general rule puts the result before the user's text in the same message. Claude Haiku 5.5 disregards a late result more often when the user's text shares its message.

So use two requests. Send the ready result in a request of its own, wait for Claude's response, and send the user's text after that response.